**`modelOverrides` and the 1M window on Amazon Bedrock**

`modelOverrides` is a Claude Code setting whose entries map a model to a provider identifier such as an Amazon Bedrock application inference profile ARN. The mapping also affects context size. In Claude Code on Amazon Bedrock, an application inference profile ARN gets the 1M token context window when a `modelOverrides` entry maps its model to it. Setting `CLAUDE_CODE_DISABLE_1M_CONTEXT=1` keeps the window at 200K instead.